`components` is one of five encrypted plugin version fields in the Plugins API for Claude Enterprise organizations that use a customer-managed encryption key. The others are `display_name`, `description`, `manifest_version`, and `release_notes`. During a period when the key is unavailable, `null` can appear in these fields on every plugin and every version in a response. Reading `null` at such a time therefore does not show that the version declared no components, and the same caution holds for the other four fields.